**The window is proxied, but task commands go direct**

Olu supports macOS and Windows laptops at a logistics company that distributes its routing rules as a PAC (proxy auto-configuration) script. In Claude Desktop on 3P (third-party), the window's traffic obeys the rules, but firewall logs show `curl` commands from a task trying to connect directly.

Those commands run in the sandboxed shell, an isolated environment. On macOS and Windows, the shell works from its own copy of the PAC script. The app downloads that copy from the address in the OS proxy settings when the sandbox starts.

Without a copy, the shell's commands connect directly, or through a proxy server that the OS proxy settings also name. Olu therefore checks whether the script's address was reachable when the sandbox started and whether it returned a real PAC script. On Linux, no proxy settings reach the shell at all.